Financial filings, websites and news are examples of external material that can reveal what a target account cares about. Placed alongside data from a company's sales and marketing stack, they form the input that Claude analyzes in one AI sales assistant. Tome built that assistant and pulls both the internal and external data together, as Anthropic's customer case study describes.